**Timeline of Retired Claude Models**

The models below are retired and can no longer be used. The dates hold for the Claude API, Claude Platform on AWS, Microsoft Foundry and Claude Models on Google Cloud (Anthropic managed). Amazon Bedrock and Claude Models on Google Cloud (Google managed) decide their schedules separately.

**2025**

- *Jul 21:* Claude 2.0 (`claude-2.0`), Claude 2.1 (`claude-2.1`) and Claude Sonnet 3 (`claude-3-sonnet-20240229`).
- *Oct 28:* both releases of Claude Sonnet 3.5, `claude-3-5-sonnet-20240620` and `claude-3-5-sonnet-20241022`.

**First half of 2026**

- *Jan 5:* Claude Opus 3 (`claude-3-opus-20240229`).
- *Feb 19:* Claude Sonnet 3.7 (`claude-3-7-sonnet-20250219`) and Claude Haiku 3.5 (`claude-3-5-haiku-20241022`).
- *Apr 20:* Claude Haiku 3 (`claude-3-haiku-20240307`).
- *Jun 15:* Claude Opus 4 (`claude-opus-4-20250514`) and Claude Sonnet 4 (`claude-sonnet-4-20250514`).

**Second half of 2026**

- *Aug 5:* Claude Opus 4.1 (`claude-opus-4-1-20250805`).
- *Nov 30:* Claude Sonnet 4.5 (`claude-sonnet-4-5-20250929`). Amazon Bedrock's `bedrock-runtime` still serves this model.

Retirement order does not strictly follow version order. Claude Haiku 3 outlasted Claude Haiku 3.5 by about two months, and it also remained after Claude Sonnet 3.7 had gone. Models that share a date stamp in their IDs can also leave at different times: `claude-3-sonnet-20240229` retired in July 2025, while `claude-3-opus-20240229` stayed until January 2026. By contrast, the two IDs ending in `20250514` retired together.